No API key is needed to let Claude query an indexed codebase through this Claude Marketplace plugin, because users connect through OAuth. What a user must have is an account with the service, access to a workspace that has been indexed, and a repository ready for queries. These are the stated requirements of the Graphify plugin, and the account in question is a Graphify account.